Wasted first attempts might seem likely to erase any saving from trying coding tasks cheaply before escalating. Anthropic's coding runs showed otherwise: with those failed attempts billed in, spend was slightly more than half of what the higher setting cost across all tasks, and the pass rate held or came out marginally ahead. The approach behind this directional result is re-running failures at higher effort, which needs a usable failure signal and a Claude API model that exposes `output_config.effort`.